`:workspaces:members` and `:workspaces:rate-limits` are the two `ant beta:organization` suffixes for Claude Admin API resources nested under a workspace. The first handles a workspace's members at `/v1/organizations/workspaces/{id}/members`, and the second reads its rate limits from `GET /v1/organizations/workspaces/{id}/rate_limits`. The Python SDK mirrors the nesting, with an underscore where the CLI has a hyphen.

```python
client.beta.organization.workspaces.members      # members of a workspace
client.beta.organization.workspaces.rate_limits  # rate limits of a workspace
```